**How many subagents does the eval hill-climbing loop need?**

*I've built multi-agent setups before, so I figured on one agent to edit code, one to log the change, and one to run the eval.*

Just one: the analyzer. `/claude-api hillclimb`, the loop that iterates on a Claude-powered app against a fixed eval, spawns the analyzer subagent when that is useful and uses no others. The quick steps of a round, such as applying the change and writing the `vN/change.*` record in that round's directory, are done directly in the main session. Running the eval doesn't call for an agent either, since in an interactive session the runner command is launched as a background `Bash` call.